**Q: earnings-preview-beta template: is loading the annotation plugin's script tag enough?**

It is not. S&P Global's earnings-preview-beta report template marks it as critical that the Chart.js annotation plugin be registered before any charts are created. That plugin draws the vertical dashed lines at earnings dates on the stock price chart. It is loaded from a CDN and becomes available as a global once its script tag loads, but it must still be registered explicitly with `Chart.register(window['chartjs-plugin-annotation'])`. You do not have to add the call if you build from the template, because its script block already contains it, ahead of the chart helper functions:

```js
if (window['chartjs-plugin-annotation']) {
  Chart.register(window['chartjs-plugin-annotation']);
}
```